# Annotated listing: each argument of a cache pre-warm call in Python

The call below uses the Anthropic Python SDK to put a system prompt into Claude's prompt cache ahead of user traffic. The notes explain why each argument looks as it does.

```python
client = anthropic.Anthropic()

prewarm = client.messages.create(
    model="claude-opus-5-6",
    max_tokens=0,                                        # 1
    system=[                                             # 2
        {
            "type": "text",
            "text": "You are an expert software engineer...",
            "cache_control": {"type": "ephemeral"},      # 3
        }
    ],
    messages=[{"role": "user", "content": "warmup"}],    # 4
)
print(prewarm.stop_reason, prewarm.content, prewarm.usage)  # 5
```

1. A zero output budget makes the API read the prompt, write the cache at the breakpoint and return without generating.
2. The system prompt is passed as a list of blocks so that a block can carry `cache_control`.
3. The breakpoint belongs on the last block that this call has in common with the follow-up request, which is usually the system prompt or the tool definitions. It is deliberately explicit. A top-level `cache_control` argument would turn on automatic caching, which marks the last block. Here that is the placeholder, and an entry keyed to it would be missed by the real request.
4. `"warmup"` has no special meaning. Any string with non-whitespace content is acceptable; it is read into the model and left unanswered.
5. These attributes show the outcome: `"max_tokens"`, `[]` and the token counts.

Two settings absent from the listing also matter. If real requests set a thinking configuration or `output_config.effort`, the pre-warm should use the same values. They are rendered into the prompt, and differing values can leave an entry that real traffic never hits. Extended thinking (`thinking.type: "enabled"`) cannot be combined with `max_tokens: 0`; the request is rejected.